If underlines on misspelled words stop appearing partway through a Claude Code session and return only after a restart of Claude Code, the external spell checker may have hit one of two limits. One limit is two consecutive failures, because Claude Code relaunches the program automatically only after the first. The other limit is three responses that each took longer than 15 seconds, and every such slow response also leaves the pending words without marks. Both rules belong to the spell checking feature that the `spellcheck` setting turns on, and failures count at startup as well as mid-session.